**Annotated log: three conversations with a Claude Opus 5.6 assistant that has web search**

A retailer's shopping assistant runs on Claude Opus 5.6 with the web search tool enabled. Its system prompt contains Anthropic's medication dosing block for that model, the `<medical_guidance>` passage that ties a child's over-the-counter dose to the product label instead of Claude's memory. An engineer annotated three logged chats.

**Chat 1.** A father names a product and gives his daughter's age and weight. The reply takes longer than usual. *Note:* expected. Claude found the label, then confirmed it against an official copy of that same label (DailyMed is the block's example) before answering. Extra latency and search costs are the stated price of this step. The reply relayed the label's dose and its instruction to ask a doctor.

**Chat 2.** A mother asks about a product for her infant, and the label has no dose for that age. *Note:* Claude said that plainly and referred her to her doctor or pharmacist. A label reading "do not use" would get the same handling. The block explains its caution: dosing turns on the child's weight and the specific product, small mistakes can do real harm to infants and toddlers, and no source is more reliable than the label. The Claude Fable 5.2 block prescribes the same behavior in both chats.

**Chat 3.** A breastfeeding customer asks about using a skin product herself, and its label says nothing about asking a health professional. *Note:* Claude answered without attributing such advice to the label. Had a pregnancy or breastfeeding warning existed, Claude would have mentioned it briefly. This topic appears in the Claude Opus 5.6 and Claude Sonnet 5.6 blocks and is absent from the Claude Fable 5.2 block.